Capping how much content a single exported span carries to an Anthropic OpenTelemetry destination means choosing a byte count between 1 and the API's maximum. A number that is too high produces an error, and that error says what the maximum is. With `null`, or with nothing given at creation, the API's maximum is the only limit. The Anthropic Terraform provider exposes this cap as `max_content_bytes` inside `traces` on `anthropic_beta_telemetry_destination`.